Link status in Anthropic's Verification Portal decides where an admin accepts the terms for offering zero data retention (ZDR) on Claude to end customers, a company's own customers. With linked organizations, the admin accepts once in an organization on the Claude API, and that covers every linked organization set to **Customer use** except HIPAA-ready ones. Organizations kept unlinked each need their own acceptance. Links are made at https://portal.anthropic.com/linked-accounts, and a company can't undo a link itself, so check for reasons to wait before linking.